To find out how widely Claude Code is being used in a Claude for Teams or Enterprise organization, look at daily active users, sessions, and contribution metrics. All three appear on the analytics dashboard, located at claude.ai/analytics/claude-code. For analysis outside the dashboard, CSV export is available for the contribution data.